Vague skill descriptions, and descriptions that overlap, are what an audit of a shared agent's existing skills looks for in Anthropic's single-agent-loop-kit. The kit's Step 5, Upkeep, which covers habits for a single agent that many teams add to, assigns that audit to the same command it uses to draft new skills:

```
/skill-creator
```